**Q: Say my lead agent gets a code review back from a subagent, fixes the bugs, and wants a second look. Does that reviewer remember the first pass? (Claude Managed Agents)**

Yes. In Claude Managed Agents (beta), a subagent runs in a session thread, its own event stream with its own conversation history, and that thread is persistent. The lead can message the reviewer it called earlier, and the reviewer still has everything from its previous turns, including the first review. The thread remains available until you archive it.

This applies to subagents only. The threads of a dynamic workflow run can't receive follow-up messages from the agent, and the server archives each of them by the end of the run. Idle subagent threads also count toward the session's limit of 25 child threads at a time.